`mcp_server_url` and `secret_name` serve as credential keys in Claude Managed Agents vaults (beta); a vault is the collection of credentials for one end user. When a credential is archived, its secret payload is purged but its key is not hidden: it remains visible on the archived record. Archiving also frees the key, which means a replacement credential can be created with the same `mcp_server_url` or `secret_name`.